If tool-call count has no column in the full viewer of a Claude app eval report, or in the status table for hillclimb (iterative improvement against the eval), check whether it was selected during `/claude-api build-eval`. That workflow offers a menu of per-case measurements beyond output quality, including cost, latency and refusals, and only the selected ones get displayed. The selections are stored in `_state.json` under the name `perf_fields`.